**New to this. Does the Claude Code self-hosted runner set up git identity and commit signing for me, or do I script that?**

It can do it for you, but the option is off by default. Start the runner with `--configure-git`, or set `SELF_HOSTED_RUNNER_CONFIGURE_GIT=1`. At startup the runner then does four things:

- writes a global git identity
- enables Anthropic commit signing
- turns on git push negotiation, which requires Claude Code v2.1.257 or later
- installs commit hooks that append a `Co-authored-by:` trailer

The runner is the process that executes Claude Code cloud sessions on your hosts, part of self-hosted environments, which are in public beta on Team and Enterprise plans.